**Q: I keep hitting different 3000-something errors while testing my Zoom Video SDK app on Linux. Could you give me the whole list so I can map the numbers to names?**

Those are session errors. The Linux API reference in the Zoom plugin for Claude (`anthropics/knowledge-work-plugins`) places them in the 3000+ range of the `ZoomVideoSDKErrors` enum, with eleven values from 3001 to 3011. A failed join is 3001. Two codes concern passwords: 3008 is `Session_Need_Password` and 3009 is `Session_Password_Wrong`. Codes 3005 and 3006 are `Session_Reconnecting` and `Session_Disconnecting`.

```cpp
// Session errors (3000+)
ZoomVideoSDKErrors_Session_Join_Failed = 3001,
ZoomVideoSDKErrors_Session_No_Rights = 3002,
ZoomVideoSDKErrors_Session_Already_In_Progress = 3003,
ZoomVideoSDKErrors_Session_Dont_Support_SessionType = 3004,
ZoomVideoSDKErrors_Session_Reconnecting = 3005,
ZoomVideoSDKErrors_Session_Disconnecting = 3006,
ZoomVideoSDKErrors_Session_Not_Started = 3007,
ZoomVideoSDKErrors_Session_Need_Password = 3008,
ZoomVideoSDKErrors_Session_Password_Wrong = 3009,
ZoomVideoSDKErrors_Session_Remote_DB_Error = 3010,
ZoomVideoSDKErrors_Session_Invalid_Param = 3011,
```